**`IAuthService`**

`IAuthService` is the authentication interface of the Zoom Meeting SDK. The Zoom plugin's Linux reference lists seven methods for it. Three return an `SDKError` value, and the other four report status, identity or account information.

| Method | Purpose | Returns |
|---|---|---|
| `SetEvent(IAuthServiceEvent*)` | Set auth callback | `SDKError` |
| `SDKAuth(AuthContext&)` | Authenticate with JWT | `SDKError` |
| `LogOut()` | Logout | `SDKError` |
| `GetAuthResult()` | Get auth status | `AuthResult` |
| `GetSDKIdentity()` | Get SDK identity | `const zchar_t*` |
| `GetAccountInfo()` | Get account info | `IAccountInfo*` |
| `GetLoginStatus()` | Get login status | `LOGINSTATUS` |